**New to all this. Could someone show me a full curl command for deleting a telemetry destination on the Claude API? I have an API key but don't know where it goes.**

The key goes in the `Authorization` header as a Bearer token. Set `ANTHROPIC_API_KEY` to your key and `DESTINATION_ID` to the destination's ID, which looks like `tdst_...`, then run:

```bash
curl https://api.anthropic.com/v1/organizations/telemetry_destinations/$DESTINATION_ID \
    -X DELETE \
    -H 'anthropic-version: 2026-10-21' \
    -H "Authorization: Bearer $ANTHROPIC_API_KEY"
```

`-X DELETE` sets the HTTP method, and the first `-H` sends the optional `anthropic-version` header. This calls the Delete a Telemetry Destination endpoint, which removes the destination and its workspace list and stops spans from going there. The deletion can't be undone.